# Four questions about renewing credentials in self-hosted Claude Managed Agents

These answers cover a Kubernetes install made with the two Helm charts in the release archive, `cma-server` and `cma-sandboxes`.

**We ran `helm upgrade` on the server chart and the environment key didn't change. Why?**
The `cma-server` chart writes a new key to the Secret only when the current one expires within 60 days. Run the upgrade again inside that window. No other process renews this key.

**How is the dispatcher's certificate renewed?**
By hand, with the commands from the install. Return to the install step named "Create the sandboxes' namespace and certificate", and repeat its `openssl` command and the two `kubectl` commands that follow. Finish by restarting the dispatcher, which hands sessions to sandbox pods:

```bash
kubectl -n cma rollout restart deployment/cma-dispatcher
```

**How do we get another key for an environment that our own workers poll?**
Use the `mint-key` command of the admin CLI. Pipe in the server API key and pass the environment's ID:

```bash
echo "$ANTHROPIC_API_KEY" | ./cma-server-admin mint-key \
  -base-url http://127.0.0.1:8400 -env env_01595EKxaaTTGwwY3kyXdtbs -key-file -
```

The command prints the new key. The key's ID and expiry go to standard error. The `127.0.0.1:8400` address works only while a port-forward to the server is running. With a server that you reach at some other address, give that address as `-base-url` and skip the port-forward.

**Can we revoke the old key as soon as the new one exists?**
Not yet. Set the new key as `ANTHROPIC_ENVIRONMENT_KEY` for every process that polls, and restart each one. Revoke the old key after the last worker has stopped using it. A worker still holding a revoked key receives a `401` error and gives up the session it was serving.